During a team meeting, an engineer mentions the chart showing which Claude models and skills she uses most. The Owner of their Claude Enterprise organization, which is on usage-based billing, is surprised, because he never switched on anything like that.

He didn't have to. Member analytics, the organization-wide setting that lets members see the hourly view and usage breakdowns in Settings > Usage, has been on by default since July 11, 2026. Leaving it untouched means members see those breakdowns.

If he prefers that users not see them, he must turn the setting off: find the Member analytics toggle and switch it off. Members then still see their spend this month, any spend limits, and their signed-in devices.